Two things stayed as they were when the support-desk example in anthropics/single-agent-loop-kit switched `diagnostics` from a delegated subagent to the `diagnose_device` tool in variant v1. The first was the earlier way of reaching it, the delegate route, which continued to work in code and remained intact on `main`. The second was the subagent's own prompt, which received no edits: the file `app/prompts/diagnostics.md`.